Nobody at a small comic-lettering studio ever configured how long agents keep their files, so the owner assumes nothing gets deleted. He runs everything on Docker Compose and is preparing to go back a version.

The assumption is wrong. Self-hosted Claude Managed Agents on Docker Compose has a default idle cleanup limit of 7 days. Idle cleanup deletes a session's `/workspace` files after that much inactivity, and a missing setting leaves the default in force.

For a rollback, both the old and the new `.env` need this line, added wherever it's absent:

```bash
CMA_SANDBOX_WORKSPACE_KEEP=0
```

If the new `.env` already has a value, write it down before changing it. The studio's old release might predate idle cleanup, and that causes no trouble: the setting is safe on a release that doesn't have the feature.